At an engineering consultancy on Claude Enterprise, a spreadsheet maps each claude.ai project to a practice area such as bridges or tunnels. A developer joins it by hand to Claude spending figures at the end of each month.

Two beta releases on December 10, 2026 can replace that spreadsheet. Project tags classify a Claude Enterprise organization's usage and cost, and they became manageable through the Admin API. From its own systems, the consultancy can list its tag keys, add values to a tag key's list, and set tags on claude.ai projects. A script could add "tunnels" to an existing tag key's list and apply it to the right projects.

The same day, the Usage and Cost Analytics API could break down usage and cost by claude.ai project and by project tag. That breakdown was in beta for Claude Enterprise organizations with access to project tags.